**The Zoom RTMS heartbeat: `msg_type` 12 and 13**

`msg_type` 12 is the heartbeat message in Zoom RTMS. The client has to answer each one with `msg_type: 13`, echoing the same `timestamp`. The troubleshooting guide in the Zoom Plugin for Claude says that a connection closing after about 60 seconds is caused by not responding to it. The timeout is about 60 seconds for the signaling connection and about 65 seconds for the media connection.

```javascript
ws.on('message', (data) => {
  const msg = JSON.parse(data);
  
  if (msg.msg_type === 12) {
    ws.send(JSON.stringify({
      msg_type: 13,
      timestamp: msg.timestamp
    }));
  }
});
```